A language school wants its enrollment chat to look up course fees. So far the developer has a sentence in the prompt: "we have a fee checker that needs the language and the number of weeks." The Claude API takes this as a client-side tool definition, an object with a `name`, a `description` and an `input_schema`:

```python
TOOLS = [
    {
        "name": "get_course_fee",
        "description": "Look up the total fee for a language course.",
        "input_schema": {
            "type": "object",
            "properties": {
                "language": {"type": "string", "description": "The language to study."},
                "weeks": {"type": "integer", "description": "Course length in weeks."},
            },
            "required": ["language", "weeks"],
        },
    }
]
```

The schema's `"type"` is `"object"`. Its `properties` map gives every parameter a `type`, such as `"string"` or `"integer"`, and a `description`, while `required` lists parameter names. The list goes to `messages.create` as `tools=TOOLS` in the Anthropic Python SDK, with a model such as `claude-opus-5-6`. The definition only signals a request; the school's application still does the fee lookup.